The Zoom Video SDK GTK quickstart (videosdk-linux-gtk-quickstart) has three layers: the GTK user interface on top, a video processing layer in the middle, and the Zoom Video SDK at the bottom. The Zoom plugin's video-sdk/linux skill names four key components. `VideoRenderer` is the SDL2-based rendering engine, `VideoDisplayBridge` connects the SDK to the renderer, `PreviewVideoHandler` provides the camera preview, and `RemoteVideoRawDataHandler` handles remote participant video.